Before a new tool goes into the team's inventory, an IT administrator at a logistics firm records which outside address it talks to. A colleague has asked to use BigID through Claude, and the inventory row for the host is still blank.

The Claude marketplace listing for the BigID plugin, at claude.com/marketplace/plugins/bigid, gives the address under "What's included." The plugin contains the official BigID MCP connector, the component that links to BigID's service, and that connector connects to:

```
bigid-mcp.bigid.cloud
```

The administrator copies that hostname into the row. The same plugin also carries skills for specific BigID tasks, but the connector, shown in the listing as Bigid, is the entry that names the address.